**Where do risk detection settings go for Compose and for Kubernetes?**

*We run self-hosted Claude Managed Agents on Docker Compose today and are moving to Kubernetes. I planned to pass the risk detection options as container variables in both.*

Use the server's settings file on both platforms instead of variables. A dotted key describes nesting, one level per dot, so `risk_detection.serve` is a `serve` key inside a `risk_detection` section. If the file already has a section with that name, add the key to it. On Kubernetes, the settings sit under `config` in your existing `server` block:

```yaml
server:
  config:
    risk_detection:
      serve: false
```

This example turns risk detection off. After any edit to a setting, apply the change.